**I've read that Claude Managed Agents isn't HIPAA eligible overall. Is that just the sandbox part? I'd guess some smaller pieces of it qualify.**

No piece is carved out. Claude Managed Agents (beta) is not currently eligible for coverage under a HIPAA Business Associate Agreement (BAA), and that ineligibility extends to all Managed Agents sub-features. It stems from the stateful design: sessions run for a long time, resume after pauses, and keep conversation history, sandbox state and outputs server-side. Don't confuse this with Zero Data Retention, where self-hosted Managed Agents under Legacy ZDR is an exception. That exception is stated for ZDR. Relatedly, cloud and self-hosted sandboxes need an organization without HIPAA readiness enabled.